**How quickly does an edit to Claude's IP allowlist take effect? I want to know when to tell our team to retest.**

Allow up to 15 minutes after you save. The IP allowlist, which is in beta, doesn't necessarily apply a change the instant you confirm it, so a test run right after saving may still reflect the old list.

Claude Enterprise organizations have an extra caveat. In those organizations, a change can need more than 15 minutes to reach three things: connections that are already open, the Office add-ins, and Remote Tools. If your team tests through an Office add-in or Remote Tools, or on a connection opened before the edit, give it longer before deciding that the change failed.